**Key elements of a DSR template in `/legal-response`**

The `/legal-response` skill in Anthropic's Legal Productivity Plugin names five key elements for a data subject request (DSR) template, used to answer a person's request to access, delete or correct personal data. They are a reference to the applicable regulation (GDPR, CCPA, etc.), a specific timeline for response, identity verification requirements, the rights of the data subject (including the right to complain to a supervisory authority), and contact information for follow-up.